**Q: My teammate says the order doesn't matter: sign the zero data retention terms, then sort out routing. Is she right?**

A: Usually not. On Claude Platform, a vendor whose end customers apply to Anthropic for zero data retention (ZDR) should separate traffic into two workspaces first. The moment an admin accepts the Platform Zero Data Retention terms, ZDR access to the models those terms cover turns on in each workspace that doesn't have 30-day retention. That includes the Default Workspace. Any end customer that Anthropic hasn't approved, but whose requests still run through one of those workspaces, would get ZDR. One exception exists: if the only model you use is one for which Anthropic gave you a later date, you don't have to finish the separation before accepting.